# Annotated program: tool search in the Python Agent SDK

The program below uses the Claude Agent SDK for Python with a remote MCP server that exposes many tools. Tool search, which keeps tool definitions out of context until the agent looks for them, is set to `auto:5`.

```python
import asyncio
from claude_agent_sdk import query, ClaudeAgentOptions, ResultMessage


async def main():
    options = ClaudeAgentOptions(
        mcp_servers={
            "enterprise-tools": {
                "type": "http",
                "url": "https://tools.example.com/mcp",
            }
        },
        allowed_tools=["mcp__enterprise-tools__*"],
        env={"ENABLE_TOOL_SEARCH": "auto:5"},
    )

    try:
        async for message in query(
            prompt="Find and run the appropriate database query",
            options=options,
        ):
            if isinstance(message, ResultMessage) and message.subtype == "success":
                print(message.result)
    except Exception as error:
        print(f"Session ended with an error: {error}")


asyncio.run(main())
```

**`allowed_tools`.** The trailing `*` is a wildcard that pre-approves all tools from `enterprise-tools`.

**`auto:5`.** Tool search activates when the deferrable definitions reach 5% of the context window. The SDK adds them into one total: every MCP tool from any server that isn't marked `alwaysLoad`, plus the built-in tools that load on demand. Core built-in tools such as Bash, Read, and Edit are left out of it. If one of your plugins has a mod that defers a tool or loads it upfront, the total shifts.

**The loop.** Only a `ResultMessage` with subtype `"success"` is printed. The try/except is needed because a single-shot `query()` raises after yielding an error result.

**During a run.** Once tool search is active, a discovered tool stays usable on later turns. That lasts until the SDK compacts the messages where the agent found it, and the agent then searches again when it next needs the tool. Substitute your own server's URL for `https://tools.example.com/mcp` before running.